**I read that EFS requests take the project in an `anthropic-workspace-id` header. Is that what I set when using Anthropic's SDK against Bedrock?**

Not with the Anthropic SDK's `bedrock-runtime` client. That header is how the Messages API on Amazon Bedrock takes the project ID. The SDK client calls `InvokeModel` underneath, and `InvokeModel` reads the end customer's project from `X-Amzn-Bedrock-ProjectIdentifier`. In Python you pass it like this:

```python
extra_headers={"X-Amzn-Bedrock-ProjectIdentifier": "proj_abc123def456"}
```

The SDK's workspace ID argument won't do the job either, because it doesn't name the project. Getting this wrong is quiet: a request naming no project can be served without Enterprise Frontier Safeguards (EFS) and without an error. Install the latest SDK version along with its Bedrock package before you start.